Planning for the key moments of an upcoming lesson is something a teacher can do with Claude's help through a skill in Claude for Teachers. Anthropic developed it together with Learning Commons and announced it on August 28, 2026, as a back-to-school addition alongside a second new skill, Check for understanding. The planning skill is named Lesson preparation.